An IT administrator at an accounting firm hears from a partner that "the Claude thing in Excel is broken" and has nothing more to go on. For this case, the claude-for-msft-365-install plugin in Anthropic's anthropics/financial-services repository has a `debug` command (`commands/debug.md`), which has Claude help an enterprise admin diagnose a Claude for Office add-in deployment. Claude is told to ask what is wrong first and to route by the answer. Six symptoms have routes: users still seeing old config after a manifest update, a "Connection failed" screen, an add-in missing from Excel or PowerPoint, a wish to test a manifest locally by sideloading it, a sign-in popup that fails or loops (handled under admin consent), and a need to see the browser console through devtools. The administrator's first job is therefore to find out which of these the partner means.